# The EFS storage deploy command, argument by argument

A single AWS CLI command creates the Amazon S3 bucket, KMS key and roles for customer-managed storage in Enterprise Frontier Safeguards (EFS) on Claude Platform. The Claude Console provides it with values filled in, possibly with added options. Its basic shape is:

```bash
aws cloudformation deploy --stack-name anthropic-storage-<RoleDigest value> \
  --region us-east-1 --template-file <this file> \
  --capabilities CAPABILITY_NAMED_IAM \
  --parameter-overrides OrganizationId=... BucketName=... RoleDigest=...
```

**`--stack-name`.** The name ends in the RoleDigest, the 20-character value that makes this stack's role names its own. It has to equal the `RoleDigest` parameter later in the command. A mismatch produces an error about `Fn::Select` and alters nothing, so the fix is to put the right value in both spots. An existing stack named otherwise cannot take this template; leave it alone and contact Anthropic.

**`--region`.** Use us-east-1 unless the Console displays a different region. A bucket anywhere other than the region entered in the Console fails the Console's "Test setup" check.

**`OrganizationId`.** Copy the Anthropic organization id verbatim, not the AWS Organizations id. The roles demand an external id made from it whenever they are assumed, so a different value leaves Anthropic unable to use them.

**`BucketName`.** `acme-efs-storage` fits the pattern `^[a-z0-9][a-z0-9-]{1,61}[a-z0-9]$`; `acme.efs.storage` does not, because dots are excluded.

**`UserProfileId`.** When the bucket serves one customer of a company, append `UserProfileId=<user profile ID>` to the end.

The identity running the command matters too. The bucket policy denies roles whose names begin `anthropic-efs-`, sparing only path-less roles in the same account that begin `anthropic-efs-<RoleDigest value>-`. A deployment role should have `anthropic-efs-` in neither its name nor its path.